**An `ls`-style view of a memory store, without the text**

*For debugging I want paths, sizes and short hashes from a Claude Managed Agents memory store. I figured sizes require pulling full content. Python, please.*

They don't. `content_size_bytes` and `content_sha256` are available in the default metadata-only listing, so `view="full"` isn't needed:

```python
for m in client.beta.memory_stores.memories.list(store.id, path_prefix="/"):
    if m.type == "memory":
        print(f"{m.path}  ({m.content_size_bytes} bytes, sha={m.content_sha256[:8]})")
    else:  # "memory_prefix"
        print(f"{m.path}/")
```

A `"memory"` entry prints its path, byte size and the first eight characters of its hash. A `"memory_prefix"` entry is a directory-like node with just a `path`, so it prints with a trailing slash. Memory stores are in public beta (`agent-memory-2026-07-22`, set automatically); if `client.beta.memory_stores` is missing, upgrade to the latest SDK release.